**Q: We're planning to run agents under Anthropic Sandbox Runtime (srt). I assume its proxy looks at the requests going through it and blocks suspicious ones, right?**

No. srt, Anthropic's tool for sandboxing processes at the OS level, filters the network by destination only: it restricts which domains a sandboxed process is allowed to connect to. Beyond that, it does not inspect the traffic passing through the proxy. That puts the responsibility on you to allow only domains you trust. In `~/.srt-settings.json`, the policy looks like this before you add any entries:

```json
{
  "network": {
    "allowedDomains": [],
    "deniedDomains": []
  }
}
```

Each name added to `allowedDomains` should be one you trust.